A data analyst at a logistics company only wants to make calls to Zoom and has no interest in listening for events, so he switched off the listening part of his app. Now the user sign-in step he was counting on no longer works.

His app uses Zoom Rivet, and the explanation is in "Rivet Common Issues", the troubleshooting guide in the partner-built Zoom plugin of Anthropic's knowledge-work-plugins repository. Under "API-only mode confusion", the symptom is that OAuth expectations fail when the receiver is disabled. The cause is this setting:

```js
disableReceiver: true
```

According to the guide, `disableReceiver: true` disables OAuth flow behavior. Turning off the receiver to run in API-only mode therefore takes the OAuth flow with it. The analyst should look for this option in his configuration first whenever OAuth stops behaving as he expects in API-only mode.